**Questions and answers: what Claude reads on the Word path**

*What is the Word path?*
It is a delivery route in `k12-lesson-plan-creation`, the lesson-planning skill in the GitHub repository anthropics/k12-teacher-skills. Its specification is the file `rendering/docx.md`. Each document on this route is an editable Word file.

*Does Claude also make an artifact or a Claude Doc on this route?*
No. The skill states that neither one is made on the Word path.

*Is `lesson.json` written at the rendering stage?*
The file, which is the input to the renderer, already exists from the skill's step 5a. At the rendering stage Claude only adjusts it, and only if an adjustment is needed.

*What does the skill tell Claude to read before rendering?*
The "Word path only" part of `references/lesson-json.md`. That part describes the renderer's handling of headings, labels, blocks, print-safety and `theme`.

*Do page layouts change for Word output?*
The subject file's page-layout skeletons carry over to the Word path as written.

*May Claude study the renderer scripts to learn more?*
It may not. Everything in `scripts/` counts as a renderer script, and the skill forbids opening those files or using cat, head or grep on them. The skill's reason is that `rendering/docx.md` already specifies their behavior in full.